**Where do I go to try syllabus mapping with Claude?**

*I'm not technical. Is this dependency graph thing something I can just open and use?*

Yes. The workflow can be tried in Claude on web or desktop at claude.ai, and it happens in a chat. Attach your syllabus, ask which topics depend on which, and Claude draws a dependency graph inside the conversation showing which weeks are locked by prerequisites and which you have room to rearrange. A good first candidate is a course whose middle weeks you keep moving around. The attachment can be simple, as a list of topics with week numbers is enough to start.